**Carry-over when a new Claude product arrives (Claude Enterprise)**

Carry-over is the usual result when a new Claude product joins an existing Claude Enterprise deployment: most of the structure that administrators already built stays unchanged. It covers five things: the organization boundary, groups and roles, governance posture, caps, and visibility pieces. These hold steady because they reflect the organization's objectives rather than the current state of the products. Carry-over is the typical outcome and not a guarantee, so administrators should still re-check each of those settings against anything new about the arriving surface.